Claude Science was applied to a chemistry task in which it processed and interpreted raw data files from a routine quality-control sample in under 25 minutes, Anthropic reported on December 15, 2026. Its results matched the lab's own processing of the sample: Claude Science measured purity at 96.4%, while the lab's figure was 96.33%.